**Q: Two updates to the same Claude Tag bundle's plugins. Which one sticks?**

The later one. In Anthropic's beta organization API for Claude Tag, a Bundle's Plugins are changed through the Update Bundle Plugins endpoint:

```
POST /v1/organizations/claude_tag/bundles/{bundle_id}/plugins
```

When two updates are made, the later update wins. The request's `plugin_ids` field replaces the Bundle's whole list of Plugins, so if both requests send a list, the Bundle ends up with the list from the later request. A Plugin that appeared only in the earlier request's list would no longer be in the Bundle.